**`requires_action` and the ordering rule for system messages**

`requires_action` is a stop reason of an idle Claude Managed Agents (beta) session that has tool events pending. In that state, a `system.message`, the event that appends system-level context, must trail a tool result event in the same request. Sent alone or with a `user.message`, it is rejected until you resolve the pending tool events. One exception exists: a session with async tools, where the agent calls tools from scripts it writes, can accept a `user.message` with a `system.message` after it.